**Q: curl goes through fine, but Claude just sits there. Where do I look?**

Start with `/mcp` inside your Claude Code session, which shows the status of your channel server (the MCP server that forwards webhooks to Claude). If the status is `failed`, the usual cause is a dependency or import error in the server file.

To read the actual error, restart with debugging turned on:

```bash
claude --debug --dangerously-load-development-channels server:webhook
```

Then open the debug log at `~/.claude/debug/<session-id>.txt`, where you'll find the stderr trace. Keep the development flag on the restart, since custom channels aren't on the approved allowlist during the channels research preview, and replace `webhook` with your server's name if it differs.